On Tuesday, risk detection paused a code-migration agent at a software consultancy, and an engineer left it paused for review. On Wednesday, the team needs to restore Monday's database backup to its self-hosted Claude Managed Agents deployment. The engineer assumes that the agent will stay paused.

It will not. A database restore lifts agent pauses made after the backup, and that includes pauses from risk detection. Tuesday's pause is later than Monday's backup, so the restore would remove it.

The procedure for this case is called "Keep a pause through a database restore." Follow it unless you're sure of two things: no agent was paused since the backup, and no sandbox was force-stopped since the backup. The consultancy knows of a pause, so it starts with that procedure, which then leads back to the regular restore steps.